**Which model goes where in a two-model Python request**

To let one Claude model do the work and another guide it, put the working model (the executor) in the request's own `model` argument and the guiding model (the advisor) in a tool definition. Below, `claude-sonnet-5` executes and `claude-opus-5-6` advises, returning encrypted advice that only the executor reads.

```python
import anthropic

client = anthropic.Anthropic()

advisor = {"type": "advisor_20260301", "name": "advisor", "model": "claude-opus-5-6"}

response = client.beta.messages.create(
    model="claude-sonnet-5",
    max_tokens=16000,
    betas=["advisor-tool-2026-03-01"],
    tools=[advisor],
    messages=[{"role": "user", "content": "Design a job queue that retries failures."}],
)
```

That definition is the advisor tool, a beta Claude API feature, used here through the Python SDK.